**README excerpt: failure handling in our invoice-extraction service**

This service streams Claude Messages API responses on two routes. The `extract` route uses structured outputs to return invoice fields. The `summarize` route produces free-form text and enables Resumable Messages, a beta feature that can let a stream be resumed with a resumption token.

**General rules.** Both routes follow two best practices for stream error recovery. We rely on the message accumulation and error handling built into the Anthropic SDK. We also treat each message as a list of content blocks (`text`, `tool_use`, `thinking`) and never try to repair an incomplete tool use or thinking block, because those cannot be partially recovered.

**`extract` route.** Capture-and-resume, the technique of saving a partial response and asking Claude to continue it, is not used here. Streams with structured outputs or strict tools are the exception to that technique. After an interruption, the handler drops whatever it received and sends the original request again. Contributors who add strict tools to a new route must give it the same discard-and-resend handling.

**`summarize` route.** Long summaries may reach the server timeout. Because the request enables Resumable Messages, the stream then ends with a stop reason, and the handler reads the `message_delta` event:

- When the event has a resumption token, the handler resumes the stream.
- When it has none, the handler does not attempt a token-based resume.

The server timeout can also end in a `timeout_error` in some cases, so the handler has a separate branch for that error. These timeout steps hold only for requests that enable Resumable Messages.